# Design Note: The `Hub` in the Async Multi-Agent Recipe

**Context.** The Claude Cookbook's async multi-agent orchestration recipe (Anthropic Python SDK with `asyncio`) routes all agent-to-agent traffic through one shared `Hub` object.

**State.** Each agent has three things in the hub: an inbox list, an `asyncio.Event` for blocking waits, and a status entry. `register(name)` sets the status to `"active"`. `new_name(prefix="helper")` produces numbered names such as `helper1` and registers them in the same step.

**Writing.** `post` delivers only to registered names:

```python
def post(self, sender: str, recipients: list[str], content: str) -> list[str]:
    delivered = []
    for rid in recipients:
        if rid in self.status:
            self.inbox[rid].append({"from": sender, "content": content})
            self.event[rid].set()
            delivered.append(rid)
    return delivered
```

Setting the event wakes a recipient that is blocked. An unregistered ID is skipped without an exception, and the sender's `send_message` tool result lists it in the form `delivered to [...]; unknown: [...]`.

**Reading.** The read side is split in two. `drain(name)` empties the inbox, installs a fresh `asyncio.Event`, and hands back structured messages:

```python
def drain(self, name: str) -> list[dict]:
    msgs, self.inbox[name] = self.inbox[name], []
    self.event[name] = asyncio.Event()
    return msgs
```

`render(msgs)` turns those dictionaries into text: `<agent-message from="...">` blocks beneath the header `[Messages received while you were working:]`. An empty list renders as an empty string.

**Delivery.** Messages travel inline. Once the agent loop has executed a turn's tool calls, it drains the inbox and adds the rendered text to the final tool result:

```python
inbox = hub.drain(name)
if results:
    results[-1]["content"] += hub.render(inbox)
```

This line is the central idea of the recipe, because it removes any need for agents to poll for mail.